Status 400 accompanies most of the endpoint-specific failures when a Workspace is created through the Claude API's beta Create Workspace call. Three other statuses appear among its listed codes, apart from the general HTTP errors that any method can return. For a 403, the listed `error.details.error_code` is `sandbox_egress_restricted`. For a 409, it is `external_key_changed`. A 503 has two listed codes, `authorization_check_unavailable` and `workspace_created_incomplete`.